Priya builds internal tools for a logistics company and is writing her first Claude Code plugin. She wants each project to carry its own options for the plugin, and she would rather adapt a working sample than face a blank file.

The plugin-dev toolkit, in the GitHub repository anthropics/claude-plugins-official, has samples for this. Its plugin-settings skill includes a file named `example-settings.md`, at `plugins/plugin-dev/skills/plugin-settings/examples/example-settings.md`. The file holds four templates for plugin settings files:

- Basic configuration, with an on switch and a mode.
- Advanced configuration, with limits, lists and paths.
- Agent state file, which records an agent's task and coordination details.
- Feature flag pattern, which lists the features that are turned on.

Priya's plugin needs a file size limit and a list of allowed extensions, so she copies the advanced configuration template and trims it.